# Decision guide: should browser calls start while Claude is still streaming?

The tool runner in Anthropic's Python and TypeScript SDKs runs the agentic loop for the browser and computer toolsets, both in beta. Out of the box, it waits for Claude's response to finish and then executes that turn's calls. Early start is the alternative, in which a browser or computer call may begin during streaming.

**What turning it on takes.** Pass two options to the tool runner.

| Python | TypeScript |
| --- | --- |
| `stream=True` | `stream: true` |
| `run_tools_eagerly=True` | `runToolsEagerly: true` |

Your loop needs adjusting as well, because with `stream` set, each pass over the runner gives you a stream where you previously received a message.

**What stays the same.** Your URL policy, your file policy and your approval callable `confirm` are still consulted before a call runs. Each toolset still handles one call at a time, following the order Claude wrote. A failure still prevents that toolset's remaining calls in the turn from running.

**What differs.** `confirm` may be invoked before the response is complete. More importantly, a started call is irrevocable. When the response is cut short afterwards, at `max_tokens` for instance, or your loop exits early, the action takes place anyway and its result never reaches Claude.

**Choosing.** Early start fits when you want actions to begin sooner and can accept one occurring in a turn that gets truncated, as with reading pages or taking screenshots. The default timing fits better when an action such as a click on a submit button should not begin until the whole response has arrived, or when your approval step is meant to happen only after the response ends.